**Which roles can I assign to a workspace member?**

*I thought a workspace only had admins and regular users. Can I just send "admin" or "user" when I update a member with the Claude API?*

There are more than two choices, and each value starts with `workspace_`. When you call the Claude API's Update Workspace Member endpoint (`POST /v1/organizations/workspaces/{workspace_id}/members/{user_id}`), the `workspace_role` body parameter, which sets the user's new role, accepts five values:

- `"workspace_admin"`
- `"workspace_billing"`
- `"workspace_developer"`
- `"workspace_restricted_developer"`
- `"workspace_user"`

The short forms `"admin"` and `"user"` are not on that list, so use the full strings. For the restricted developer role, for instance, send `{"workspace_role": "workspace_restricted_developer"}`.